`NO_COLOR` and `FORCE_COLOR` behave differently depending on where you set them for Claude Code. Placed in the `env` key of a settings file, which defines environment variables for sessions and subprocesses, these two variables reach only the subprocesses Claude Code starts. They leave Claude Code's own interface unchanged. To alter the interface colors, set them in your shell before you launch `claude`.